**Q: I keep seeing "Project Glasswing" come up and I'm new to all this. What is it, and why did only a few organizations get in?**

Project Glasswing is an Anthropic program that put its most capable frontier model, Claude Mythos Preview, and that model's successor, Claude Mythos 5, in the hands of a small group of organizations securing the world's most critical software. In an announcement dated August 21, 2026, Anthropic said it had launched the project in April. The narrow start was about timing. According to Anthropic, it gave defenders a window to find and fix vulnerabilities before models with similar capabilities became generally available or reached malicious actors.